An assumptions schedule is the documentation that the datapack-builder skill, in the investment-banking plugin of Anthropic's financial-services repository, requires for its projection scenarios. The schedule shows key assumptions by scenario, namely revenue growth, margins and capex %, along with the rationale for each adjustment. It also contains sensitivity analysis on key variables, a comparison to industry benchmarks and, if available, historical forecast accuracy.